Curative's agents sit on bespoke systems for claims, prior authorization and finance, which 13 engineers at the health insurer rebuilt in 2026 using Claude Code. The team had once sized the job of building a claims system alone at 100 engineer-years. CEO Fred Turner described the result: "The claim system is Python running in AWS, and it has an MCP and it has an API, and Claude wrote it, so it understands it."